**Q: I've heard that Notion's External Agents feature runs on Anthropic's Claude Managed Agents. Is that right, and what is Managed Agents exactly?**

A: Yes, that's correct. Notion, the collaborative AI workspace, built External Agents on Claude Managed Agents. Anthropic describes Claude Managed Agents as its suite of composable APIs for building and deploying agents at scale. In Notion's case, the feature lets customers create Claude agents that work natively inside their Notion workspace. Notion product manager Eric Liu discussed the build in a Q&A with Anthropic, covering what Managed Agents handled for Notion and what had surprised him since the launch.